The beta header value for Claude Managed Agents is:

```text
managed-agents-2026-04-01
```

It is required. Beta headers give access to experimental features before they become part of the standard API. The session viewer, the Claude Console tool for inspecting an agent's activity without code, is always on for Managed Agents. Its status is beta on every model, on both the Claude API and Claude Platform on AWS.